**Outside information and a repeated routine**

Each month, an operations lead named Hana writes a status report in Word. She gathers background from outside the document by hand, then retypes the same list of steps telling Claude how to build the report.

Claude for Word, the add-in for Pro, Max, Team, and Enterprise plans, supports a feature for each chore. Connectors pull external context into the document, which addresses the gathering. Skills apply reusable task recipes, which addresses the steps she keeps retyping.

One known problem affects Windows users: after the September and October 2026 Microsoft 365 updates on Windows, some users were missing their chat history and uploaded skills in the Claude add-in, and Anthropic was working with Microsoft on a solution.